**Moving Claude Code from `us.` to `global.` profiles on Amazon Bedrock**

From a `us-*` AWS region, Claude Code's primary model resolves to `us.anthropic.claude-opus-5-6`, because the prefix follows the region. An account with `global.` inference profiles enabled can have it resolve to `global.anthropic.claude-opus-5-6` by changing the prefix that Claude Code prefers. This has no effect in GovCloud, which always uses `us-gov.`. The change is made through `ANTHROPIC_BEDROCK_REGION_PREFIX`, shown here for PowerShell and then for Bash or Zsh:

```powershell
$env:ANTHROPIC_BEDROCK_REGION_PREFIX = "global"
```

```bash
export ANTHROPIC_BEDROCK_REGION_PREFIX=global
```